**I kick off a pile of tasks in a Claude Code project and then leave my desk. Can my phone buzz when Claude needs an answer from me?**

Yes. In the Claude mobile app, open **Settings > Notifications** and turn on the **Projects** setting. You'll then be notified when one of the project's threads asks you a question. A thread is the session Claude starts for each task, and cloud threads keep going after you close your laptop, so questions can come up while you're away.

One exception: your phone might not be notified while you're using the project on your computer. Projects are in public beta on Pro, Max, Ultra, Team, and Enterprise plans.